**WSL or localhost SSH blocked in Claude Desktop on an Enterprise account**

A member of an Enterprise organization who finds both WSL and localhost SSH blocked in Claude Desktop may be seeing the result of a folder limit, since both are shut off whenever an owner restricts which folders are allowed. The same member may notice that a folder named on the organization's list is absent from the computer; missing folders aren't created. Both behaviors come from the beta workspace folders setting under Organization settings > Capabilities, which applies to Claude Desktop 4.29.0 or later.